**One error-handling helper for all our Claude API calls, streamed or not. Doable?**

Plan for two cases, because timing changes how the SDKs report a failure. When a request fails before any stream has begun, you have three things to match on: the error code (a specific cause such as `enforced_spend_limit_reached`), the HTTP status (such as 429), or a connection failure with no response. Once a stream is underway, an error arrives as an error event, and branches for one status or one code's class don't catch it. Your helper has to inspect `error.type`, or read the event's error code value and compare it with the code you care about. Upgrade first: Anthropic's error-handling examples require the latest version of the SDK.